**Q: Can I limit Claude apps gateway logins to people with our company email address?**

Yes. Add the optional `allowed_email_domains` setting to the `oidc` block of `gateway.yaml`. The Claude apps gateway then rejects any id_token (the identity token your identity provider issues at sign-in) whose email isn't in one of the listed domains. The comparison is case-insensitive. The setting is defense-in-depth against a misconfigured multi-tenant identity provider.

```yaml
oidc:
  allowed_email_domains: [example.com]
```

A separate check applies whether or not you set any domains: the gateway rejects an id_token whose `email_verified` claim is explicitly `false`. A user with an address in a listed domain is therefore still refused when the token carries `email_verified` as `false`.